The Cowork side panel is the side panel of Claude in Chrome in which a user's skills, plugins and connectors work. Claude in Chrome is the Chrome extension for paid plan users, and its features depend on which side panel the user has. On Enterprise plans, users have the classic side panel until an owner enables the Cowork side panel for them.